**Running an unapproved channel during local development in Claude Code**

A developer working locally on a channel, a source of MCP server notifications for Claude, may need to enable it although it is absent from the approved allowlist. Claude Code permits this in interactive sessions, where it can ask for confirmation. In a non-interactive `-p` run, the option is ignored. The channel is identified as either `server:<name>` or `plugin:<name>@<marketplace>` and passed to the CLI flag `--dangerously-load-development-channels`, for example `claude --dangerously-load-development-channels server:webhook`.